Before rolling out a plugin to the deal team, a fund's technology lead needs a plain inventory of what comes inside it, so he can tell colleagues which piece fits which task.

The Private Equity plugin in the Claude marketplace includes six listed skills:

- ai-readiness scans the portfolio for the highest-leverage AI opportunities.
- dd-checklist generates and tracks due diligence checklists.
- dd-meeting-prep prepares for due diligence meetings.
- deal-screening screens inbound deal flow against the fund's investment criteria.
- deal-sourcing discovers target companies, checks the CRM (customer relationship management system) and drafts founder outreach emails.
- ic-memo drafts an investment committee memo.

In these names, "dd" means due diligence and "ic" means investment committee. He can point sourcing staff to deal-sourcing and deal-screening, those working a live deal to the two dd skills and ic-memo, and operating partners to ai-readiness.